**With my own tools I add `defer_loading: true` to each definition. But I don't write definitions for tools that arrive through the MCP connector, so how do I defer those?**

Set it on the `mcp_toolset` entry in your Claude API request. For tools supplied by MCP servers through the MCP connector, `defer_loading` isn't set on individual tool definitions. The entry gives you two places for it. Its `default_config` sets `defer_loading` once for the whole MCP server, which suits a server whose tools should all load on demand. Its `configs` sets `defer_loading` per tool, for when you want to decide tool by tool. Deferred tools load into Claude's context only when Claude discovers them with the tool search tool.